Counting log records at an OpenTelemetry collector delivered by an administrator-managed settings document does not account for every model call made in Claude for Excel, PowerPoint, Word, or Outlook. Claude for M365 produces no log record for auxiliary calls that the add-in makes on its own behalf. Examples are connection checks, the brief progress headline displayed while Claude works, and context compaction, whose span is `agent.compaction`.